**Q: I keep switching windows to check on my CI run while I work with Claude Code. Can Claude keep an eye on it while we carry on talking?**

It can, with the Monitor tool. Monitor lets Claude watch something in the background and react when it changes, without pausing the conversation. Ask Claude to poll a PR or CI job and report when its status changes.

The same Claude Code tool can tail a log file and flag errors as they appear, watch a directory for file changes, track output from a long-running script you point it at, or connect to a WebSocket feed and report each message. Each watch has a deadline, 5 minutes by default, after which Claude can start it again.